Status `404` on a request to create an enrollment link, the link a Claude Platform vendor's customer uses to apply for zero data retention (ZDR), calls for checks in addition to the user profile ID. With a correct ID, the vendor confirms that it accepted the Platform Zero Data Retention terms and that the organization is set to **Customer use**. Access can take a few minutes. An error that continues goes to the account team.